**How to tell that a test upload or download worked**

Two outcomes confirm a working transfer between Claude and your MCP tool: the file appears in your product following an upload, or your storage shows that it answered a `GET` for the file following a download. To produce either one, place a test file in the folder from which Claude Code was launched and request that Claude send it to the tool, or request a file from the tool. Both the tool call and the transfer need your approval. This is the Claude Code test for experimental connector file transfers.